`client.changeView()` switches the view of an embedded Zoom meeting from code, according to the Embed Meetings guide in the Zoom plugin of Anthropic's knowledge-work-plugins repository. It is called on the Zoom Meeting SDK client with a single string, and the guide lists three accepted values: 'speaker', 'gallery' and 'ribbon'. The guide's example selects the gallery view.

```javascript
client.changeView('gallery');  // 'speaker' | 'gallery' | 'ribbon'
```